Plotting survey results with Claude calls for a way to hand over the survey data and a way to get the finished chart back. The Files API covers both steps when it is used with the code execution tool: the dataset goes up as an uploaded input, and the chart that the tool produces comes down as a download. Only the chart is eligible for download. The dataset was uploaded by the developer rather than created by the tool or by a skill, so the API does not offer it for downloading.